**I'm designing a live preview on top of a strict tool in the Claude API. Can I count on a steady trickle of input if fine-grained tool streaming is on?**

Don't build on that assumption. Fine-grained tool streaming (`eager_input_streaming` set to `true` on a user-defined tool) normally passes input fragments along as Claude writes them, with no server-side buffering. Strict tools are an exception: their input can arrive in larger parts, or all at once at the end of the call, even with the feature turned on. Your preview should cope with a few big chunks or a single late one. A strict call's block can also stay open with truncated input, so run the tool only when the stop reason is `tool_use`.